**Errors from Get Slack Workspace**

Get Slack Workspace (`GET /v1/organizations/claude_tag/slack_workspaces/{id}`), a beta Claude API endpoint for Claude Tag, has four specific error codes, and all of them come with HTTP status 403:

- `api_key_scope_missing`
- `claude_tag_writes_not_enabled`
- `compliance_configuration_restricted`
- `organization_level_scoped_api_key_required`

Each code appears as the value of `error.details.error_code` in the response body. The general HTTP errors that any Claude API method can return are also possible on this endpoint.